**We're moving an image pipeline from the Claude API to Amazon Bedrock. How big can each picture be, in pixels and in megabytes?**

Each image sent to Claude can measure at most 8000x8000 px. A stricter dimension limit takes over when one API request contains more than 20 images.

File size is where your migration matters, because the per-image maximum varies by platform:

- Claude API: 10 MB, base64-encoded
- Claude Models on Google Cloud (Google managed): 10 MB, base64-encoded
- Amazon Bedrock: 5 MB, base64-encoded
- claude.ai: 10 MB

An image that is 8 MB after base64 encoding fits on the Claude API but is over the Amazon Bedrock limit. For those API platforms, check the encoded size when you validate images.